**When is swapping the connect token actually the right move for an MCP tunnel client error? Claude Enterprise.**

Two errors in the tunnel client's log call for it.

With `HTTP 401 Unauthorized`, check the token's status on the tunnel's page first, then replace the connect token. An Owner finds that page in claude.ai under **Organization settings > Tunnels**.

With `invalid credential`, replace the token when the one you stored belongs to another tunnel. That message has other causes, such as a wrong tunnel ID or an archived tunnel, which have different fixes.

Be careful with cleanup in the second case. The old token is listed on the other tunnel's page, and you should revoke it only if no install there uses it.